The chronology skill belongs to the litigation-legal plugin in Anthropic's GitHub repository anthropics/claude-for-legal. It builds a litigation chronology, meaning a dated timeline of a dispute, or updates an existing one, working from declared document sources and from files the user uploads. The skill extracts dated events, removes duplicates and tags each event by significance according to the matter theory, the theory of the case recorded for that matter. It is meant for requests to build a timeline from a production or matter file, phrased for example as "chron from the production" or "what happened when".